Joining a Zoom meeting and starting one are different actions, and a Meeting SDK integration indicates which it wants with a number: 1 starts the meeting, while 0 joins it. That number is the `role` value, according to the concept page "Meeting URLs vs Meeting SDK Joining" in the REST API skill of the partner-built Zoom plugin for Claude.